A hobbyist named Tomás is writing a trivia bot that should look up recent sports results online. He copied the long dated identifier into both fields of his tool definition, and he is unsure which string his response-handling code should match on.

The Claude API's web search tool uses two different strings. In the beta Messages endpoint (`POST /v1/messages`), `type` carries the version, such as `"web_search_20250305"` or `"web_search_20260209"`. The `name` is `"web_search"` for both of those versions.

```json
{"type": "web_search_20250305", "name": "web_search"}
```

The name is how the model calls the tool and how the tool appears in `tool_use` blocks. Tomás should therefore put the dated string only in `type` and match on `web_search`. If he moves to `web_search_20260209`, he changes `type` and keeps `name` as it is.